Two sister companies each built an app whose customers connect their own organizations and pay for the Claude usage. The gardening advice chatbot went live on the day it was published, while the travel itinerary builder shows **In review**. Their developers compare settings and find nothing that explains the gap.

The cause is how each owner pays Anthropic for API usage. A Linked billing app on Claude Platform (Claude Platform OAuth, in beta) skips review when its owner's organization has invoiced billing: Anthropic invoices it for API usage, and it doesn't buy prepaid credits. The gardening company pays that way, so clicking **Publish app** and then **Publish app** in the dialog box made its app live. The travel company buys prepaid credits, so Anthropic reviews its app. Until approval, only its test users can link, each with a monthly spend cap of $50 USD or less.